Every change at a commercial laundry group needs a rollback plan. A developer enabling Anthropic's safeguards program for a vendor's Claude-based maintenance assistant types "switch it back off ourselves" in that field.

The entry doesn't hold for some choices in Enterprise Frontier Safeguards (EFS) setup. A company can't itself undo accepting the terms, linking another of its organizations, or selecting **Customer use**. The first step of turning on EFS, which is in beta, comes before any of these: read what getting access changes. After that, the developer goes to the Verification Portal at https://portal.anthropic.com, opens **Enterprise Frontier Safeguards** under **Programs**, and clicks the setup button shown, such as **Finish setup**. He answers how each organization is used, confirms the program requirements and accepts the terms. The change request should mark those three choices as ones the company can't reverse alone.